**`actor_ids[]` replaces `user_ids[]`**

`actor_ids[]` is the filter in the beta Usage and Cost Analytics API that limits results to particular actors, meaning the identities behind requests. It takes the place of `user_ids[]` from the legacy Claude Enterprise usage and cost reports. The values are the same tagged `user_...` IDs, so a migration renames the parameter and leaves the stored IDs as they are.

```
user_ids[]=user_...      # legacy Claude Enterprise reports
actor_ids[]=user_...     # Usage and Cost Analytics API
```